Duplicate items are likely when a watcher follows both the Federal Register and the SEC, because news that the SEC has adopted a rule typically appears in both. The reg-feed-watcher catalog in Anthropic's regulatory-legal plugin therefore says to deduplicate. The same entry points to EDGAR structured-filing feeds (sec.gov/structureddata/rss-feeds), refreshed every 10 minutes in business hours, and to the agency's feed hub at sec.gov/about/rss-feeds. The entry is SEC Press Releases, a no-auth RSS feed listed as of May 2026 at `https://www.sec.gov/news/pressreleases.rss`.